A community theater keeps its lighting cues in a plain-text file, and the stage manager's app lets her say things like "move the blackout after the second song." At present Claude replies with the whole revised text, and the app overwrites the file by hand-written logic.

With the Claude API's code execution tool, Claude can work on the file directly in a sandboxed container. `text_editor_code_execution` creates, views and edits files there, so Claude can open the cue sheet, change it, or start a new one for the next show. The developer does not list it separately. Access comes automatically when the request declares the code execution tool:

```json
{
  "type": "code_execution_20260120",
  "name": "code_execution"
}
```

The edits run on Anthropic's infrastructure, with no client-side execution, and the results of file operations come back in `text_editor_code_execution_tool_result` blocks.